**`\Anthropic\Messages\TextBlock` and raw-schema responses in PHP**

`\Anthropic\Messages\TextBlock` is the content block class that carries the JSON when the Claude PHP SDK sends a raw schema for structured outputs. The block sits in `$message->content`, and its `text` property is a JSON string. One way to reach it is `array_find()` with an `instanceof` test, raising an exception when nothing matches.

```php
$textBlock = array_find($message->content, static fn ($block): bool => $block instanceof \Anthropic\Messages\TextBlock)
    ?? throw new \RuntimeException('Expected a text block in the response.');
$contact = json_decode($textBlock->text, associative: true);
```

With `associative: true`, `$contact` is a PHP associative array, so a field is read as `$contact['email']`.